**Passing a version, betas and a workspace when listing memory stores**

A version string, a list of beta names and a workspace ID can each travel as a request header when a client lists memory stores with the Claude API's beta `GET /v1/memory_stores` endpoint. All three are marked optional. The version goes in `anthropic-version`, the beta names (an array) go in `anthropic-beta`, and the workspace ID goes in `anthropic-workspace-id`. The Claude Platform on AWS example for List Memory Stores sends all three, using `$ANTHROPIC_AWS_WORKSPACE_ID` for the workspace.